On a napkin, the builder of a Claude-powered wedding-speech helper multiplied "about a thousand tokens" by 60 test cases and called that the price of an eval run. A second model scores each speech, and the napkin ignored it.

For an eval hill-climb, in which a fixed eval is rerun after every change to the app, the cost of one pass at one rep, written $X, comes from real numbers and not from a guess. The builder opens a recent results file and sums the `usage` fields across all cases. If no results file exists yet, a small sample run supplies those fields. Because this eval is model-graded, the judge calls go into the same sum. The resulting token totals are then multiplied by per-token prices to produce $X.